# Worked example: one uploaded file through the Zoom Scribe Fast Mode proxy

Suppose a client posts a media file to `/transcribe` on a server running the Fast Mode Node Example from the Zoom plugin's scribe skill. The file is in a form field named `file`, and the client sends no `language`.

**1. The upload is received.** The upload middleware `multer` is configured for memory storage, so the file's bytes are available as `req.file.buffer`.

```js
const upload = multer({ storage: multer.memoryStorage() });

app.post('/transcribe', upload.single('file'), async (req, res) => {
  const token = generateJWT();
```

**2. A token is created for this request.** Inside `generateJWT()`, the JSON Web Token's time claims are computed as follows:

```js
const iat = Math.round(Date.now() / 1000) - 30;
const exp = iat + 60 * 60;
```

If the current Unix time is 1700000030, `iat` is 1700000000 and `exp` is 1700003600, one hour after `iat`.

**3. The settings are assembled.** With no language given, `config` holds `language: 'en-US'`, `word_time_offsets: true` and `channel_separation: false`.

**4. The file is forwarded as multipart.** A `FormData` object gets a `file` field, a Blob of the buffer under the original filename, and a `config` field containing the settings as a JSON string.

```js
const form = new FormData();
form.append('file', new Blob([new Uint8Array(req.file.buffer)]), req.file.originalname);
form.append('config', JSON.stringify(config));
response = await fetch('https://api.zoom.us/v2/aiservices/scribe/transcribe', {
  method: 'POST',
  headers: { Authorization: `Bearer ${token}` },
  body: form,
});
```

**5. Zoom's answer goes back to the client.** The handler reads the response body as text and sends it on with Zoom's own HTTP status code, labelled `application/json`.

```js
const text = await response.text();
res.status(response.status).type('application/json').send(text);
```